**404 when creating a user profile enrollment link**

*`POST /v1/user_profiles/{id}/action_urls` on the Claude API returns 404. So the profile doesn't exist?*

Possibly, but this endpoint, which creates a Verification Portal enrollment link for an end customer, returns `404` in two situations. One is a user profile ID it can't find. The other is that creating enrollment links isn't enabled for your organization. Since the status code is identical, it can't tell you which case you're in.

Check the ID first. If it's correct and the profile exists, look to the second cause: link creation may not be enabled for your organization.